A code-review service scans pull requests for bugs and is evaluating two Claude models. To save money, the developer plans one shared config value that puts both on their cheapest working mode.

That value is `low` on the `effort` parameter, which governs how much thinking, tool calling, and self-verification a model does. Its accuracy cost differs sharply by model. Anthropic ran an internal defect-search benchmark with 10 runs per setting:

* Claude Opus 5.5 scored 34 points lower at `low` than at `medium`, for about a fifth of the cost.
* Claude Fable 5.2 scored 4.3 points lower at `low` than at `high`, for 37% less.

Each comparison is against that model's default on the Messages API. Claude Opus 5.5 saved far more and lost far more. The developer should choose effort per model, testing two or three levels for each on pull requests with known bugs and comparing detection against cost.